A program manager is puzzled. Her company's behind-the-scenes code projects sped up with AI, while a new screen for customers still crawls from one approval meeting to the next.

DoorDash hit the same split, according to co-founder Andy Fang in an "Office Hours with Boris Cherny" conversation. He said the challenge in AI adoption came particularly with more user-facing features. Unlike a platform change or a code migration, such a feature requires cross-functional buy-in: the designs need to be aligned, and the team must make sure it is solving the right problems from a product perspective.

DoorDash had put processes such as product review, ship review and design review in place for good reason, and they were historically very important for alignment. Given how fast things were moving, Fang said, they had become "a huge friction point." DoorDash responded by building alignment with cross-functional leaders.